Checking that a macroeconomic dataset is the correct one before relying on it is a step that one Claude marketplace plugin builds into its workflow. After a person states in everyday words what they want to look into, the plugin locates the relevant data, reports its origin and plots it as a chart for inspection. This is how the marketplace listing describes the use of Macrobond Assist.